**The 60% threshold for clinical extraction**

Below 60% overall clinical extraction confidence, the anthropics/healthcare Prior Authorization Review skill puts the next move to the user. Its Intake & Assessment subskill has Claude name the areas where confidence is low and present a choice between going ahead, asking for additional documentation and aborting. Going ahead may result in a pend or denial. The alert that accompanies this choice reads "LOW CONFIDENCE WARNING - Extraction Confidence: [X]%".